**The /on-brand creation prompt**

The /on-brand skill, a shared reusable command that enforces brand rules, can be created in Claude Cowork with one prompt. Send it with the folder of brand docs selected in the chat bar:

```
Turn the brand docs in this folder into a shared skill called /on-brand. The skill should enforce our color tokens, typography, spacing, and voice rules on any content or UI it generates, and refuse off-brand patterns with a short reason.
```

It points at the folder, names the output, lists what the skill covers and defines what happens when something is off-brand.